# Troubleshooting Claude Tag schedules and channel memory in a marketing channel

These entries cover Claude Tag, the `@Claude` assistant in Slack, in two situations: recurring posts such as a weekly campaign metrics digest, and channel memory, the saved entries that apply to every thread in a channel.

**The weekly digest posts at an hour nobody expected.**
Look at the message that created the schedule and see whether it named a timezone. Schedules in Claude Tag run in UTC, so a bare "every Monday at 9am" leaves out something that Claude needs. Cancel that schedule and send a new message with the timezone spelled out, as in "every Monday at 9am Eastern."

**Nobody remembers what was scheduled, or the digest is no longer wanted.**
A recurring post doesn't have to run forever. Work scheduled with Claude Tag can be listed afterward, which shows what is set up, and it can be canceled.

**Drafts use a term that the brand has dropped.**
An outdated brand voice rule may still be saved. Check the channel's memory with this message:

```text
@Claude what do you remember about this channel?
```

Find the stale entry in the reply and tell Claude to update it. Whatever Claude Tag has saved for a channel can be checked and corrected this way.

**Someone saved several paragraphs of writing guidance to memory.**
Long entries crowd out everything else in channel memory, so this is worth fixing. Use the same question to see what is stored, then have Claude update the long entry to a brief rule. A suitable entry is about as compact as "headlines use sentence case."